**Effort level and skipped thinking in a Claude tool loop**

The effort level in the Claude API, even at `xhigh` or `max`, doesn't guarantee thinking on every request of a tool loop. A tool loop is the series of tool calls and results within one assistant turn. The first request after user input typically has most of the reasoning. A later request that only processes tool results can skip thinking at any effort level, so a supported model such as Claude Opus 5.5 may answer it with no `thinking` block.